**If I lower `max_tokens`, Claude will write shorter answers and respond faster, right?**

Not necessarily. On the Claude API, `max_tokens` is a hard cap on how many tokens the model can emit on a given turn, and the API enforces it. The model doesn't see the number, so it can't plan a shorter reply to fit. A lower cap can simply cut the output off, with the response reporting `stop_reason: "max_tokens"`. Treat the parameter as a stop for replies that run on, and set it high enough that real answers don't reach it. If you want briefer output, prompt for shorter answers or use structured outputs.